**Q: Teams write permissions for the Microsoft 365 connector: what are they?**

The Claude for Government Microsoft 365 connector, which runs in Claude Desktop, has three write permissions for Microsoft Teams:

- `ChatMessage.Send` lets Claude send messages in the member's existing Teams chats.
- `ChannelMessage.Send` lets Claude post messages to Teams channels.
- `Chat.Create` lets Claude start new Teams chats.

An administrator picks them individually under **Access** on the **Microsoft 365** card of the Config page, and Claude Desktop offers a write action only when its permission is selected. If you want Claude to reply in conversations that already exist without opening new ones, select `ChatMessage.Send` and leave `Chat.Create` clear. Each selected permission must also be added and approved on the Microsoft Entra app registration.